A publishing house has a tool that sends long manuscripts to Claude for review. The developer writing its error handling wants a separate branch for failures where a document's text goes over the limit, so that editors see a specific message instead of a generic one.

The Claude Messages API has a dedicated details object for that case, `DocumentTextLimitExceededErrorDetails`. It carries an `error_code` field whose value is `"document_text_limit_exceeded"`:

```json
{ "error_code": "document_text_limit_exceeded" }
```

The developer can match on that exact string. It is distinct from other codes in the same API, such as `"image_dimensions_too_large"`, `"media_download_failed"` and `"media_processing_failed"`, each of which has its own error details object, so each can get its own branch in the handler.